**I scheduled a compaction, the run ended, and no summary ever came. When does the Ruby tool runner drop it?**

The Anthropic Ruby SDK's beta tool runner skips a compaction pending from `#compact_before_next_turn` (`compact-2026-09-04` beta) in several cases.

It is skipped with a warning when the run ends on a turn that was cut short with tool calls that never ran, for example with `stop_reason: :max_tokens`. With the resumption beta, the same applies to a turn whose last complete block is thinking or a server tool's call or result, unless you appended a message to the thread after it.

The compaction is also skipped when the run stops at `max_iterations` or when you `break` out of the block.